**Q: When I reschedule a visit through Appointment Booking for GoHighLevel, it looks for an open time before moving anything. Am I remembering that correctly?**

You are. The `move-or-cancel-appointment` skill in MakeBox's Appointment Booking for GoHighLevel plugin moves a GoHighLevel appointment to another time or cancels it, "after approval, with a free time checked first." Its description therefore sets two conditions: a free time is checked beforehand, and the change is made only after approval. One skill covers both rescheduling and cancelling. It is meant for requests that use words such as reschedule, move, change, push back, postpone, cancel or call off.